**When a TRES match, fiat alignment or ERP sync fails**

Aligning a transaction's fiat value and syncing it to the ERP have no point if the transaction was never linked to its invoice or bill. The link is made by the `matchApAr` mutation, so a failure there leaves the remaining steps moot. Whichever mutation returns an error, the user sees the exact message, unedited, along with an offer to try again. Claude receives these instructions from `tres-invoice-bill-matching`, a skill included in the TRES Finance plugin for Claude Code.